**Scheduled task access behind a custom Claude for Android widget**

A scheduled task can supply an app's content to a custom Claude for Android widget, and in that case the widget doesn't ask for permission. The task can use most apps connected to Claude, including ones connected later. Deleting the task stops new content. Deleting the widget removes its content from the widget, but copies may still exist in other places, for example the chat where the widget was made. Custom widgets are in beta on the Pro, Max, and Ultra plans.